A systems administrator has a remote desktop reachable over VNC and wonders how little code it takes to connect it to an AI model's computer controls. He prefers Python.

Claude Quickstarts (GitHub repository anthropics/claude-quickstarts) includes the Computer Toolset Quickstart, the minimal VNC example of Claude's computer toolset, `computer_toolset_20260801`. It is available in both Python and TypeScript. Its small driver handles one desktop over VNC by using the RFB protocol, with no VNC library. Alongside the driver are two scripts: one runs it with the tool runner, and the other exercises it without a model. The README states that the example shows the interface and is not production code.